An organization with zero data retention (ZDR) or HIPAA readiness on the Claude API can generate ordinary responses, stream tool calls in fine-grained form, and work with a context of 1M tokens while staying inside its arrangement. The three features behind those uses are the Messages API, fine-grained tool streaming and the 1M token context window. All three run on `/v1/messages` and qualify for HIPAA readiness, Legacy ZDR, and the beta Enterprise Frontier Safeguards arrangement known as EFS ZDR.